**A federation rule should cover one Kubernetes namespace**

A federation rule, in Workload Identity Federation (WIF) for the Claude API, matches a Kubernetes token's claims and names the Anthropic service account that the token maps to. The recommendation is a distinct rule and a distinct Anthropic service account per namespace, instead of one rule widened to span several. A rule for a `search` namespace would include these fields, with `svac_...` being the service account created for `search`:

```json
"match": {
  "subject_prefix": "system:serviceaccount:search:indexer",
  "audience": "https://api.anthropic.com"
},
"target": { "type": "service_account", "service_account_id": "svac_..." }
```